The `/vendor-ai-review` skill in the ai-governance-legal plugin (anthropics/claude-for-legal) tells non-lawyers who need an attorney, solicitor, barrister or other authorised legal professional that the professional regulator's referral service is the fastest starting point. It names the state bar in the US, the SRA or Bar Standards Board in England & Wales, and the Law Society in Scotland, Northern Ireland, Ireland, Canada or Australia. Users elsewhere are pointed to their jurisdiction's equivalent.